**Avoiding version-dependent results when mixing stdin and flags**

A script that calls the Claude API through the `ant` CLI should send the same request whichever `ant` release runs it. One habit can break that: defining the same object both in the stdin body and through a flag, because the winner can vary between versions. `model` on the beta command `beta:agents create` is such an object field. Choose one side for it, for instance the body alone with no `--model` flag:

```sh
ant beta:agents create <<'YAML'
name: Research Agent
model: claude-opus-5-6
YAML
```